Calling Claude in Amazon Bedrock (`bedrock-mantle`) in two AWS regions with short-term bearer tokens takes a token generated in each region, because a short-term Amazon Bedrock API key is valid only where it was created. You can create each one in the Amazon Bedrock console, which also generates long-term tokens. For the short-term type there is a second option besides the console: one of AWS's token generator libraries.